**What connected MCP servers let Claude Code do**

Model Context Protocol (MCP) servers extend Claude Code to several kinds of work once they are connected:

- **Issue trackers:** build the feature that a JIRA issue describes and create a PR on GitHub.
- **Monitoring:** check Sentry and Statsig for a feature's usage.
- **Databases:** look up records in PostgreSQL.
- **Designs:** update an email template from new Figma designs posted in Slack.
- **Workflows:** create Gmail drafts, such as invitations to a feedback session.